**Troubleshooting: earlier thinking disappears after enabling `clear_thinking_20251015`**

**Symptom.** An application on the Claude API uses Claude Opus 5.6 (`claude-opus-5-6`), whose default keeps all prior thinking. After the developer adds the beta thinking block clearing strategy to `context_management`, `thinking` blocks from earlier assistant turns are cleared from the prompt.

**Cause A: `keep` is missing.** An edit written as `{"type": "clear_thinking_20251015"}` does not inherit the model's default. Any model given the strategy without `keep` uses `{"type": "thinking_turns", "value": 1}`. The per-model default applies only to requests that don't include the strategy at all.

A value of 1 is strict. If the request's last message starts a new turn, thinking is removed from every earlier assistant turn. A user message starts a new turn unless it holds nothing but `tool_result` blocks, in which case it extends the turn in progress.

**Cause B: N is smaller than it looks.** The `thinking_turns` number includes the turn in progress. It also includes assistant turns that had no thinking blocks, so such turns take up places in the count.

**Fix.** State `keep` explicitly, either as a larger N (it must exceed 0) to retain the last N turns, or as `"all"` to retain every block and maximize cache hits. In the Python SDK:

```python
response = client.beta.messages.create(
    model="claude-opus-5-6",
    max_tokens=16000,
    messages=[{"role": "user", "content": "Hello"}],
    betas=["context-management-2025-06-27"],
    context_management={
        "edits": [{"type": "clear_thinking_20251015", "keep": "all"}]
    },
)
```